**Q: My understanding is that holding a key down in the Claude beta browser toolset uses the same key notation as an ordinary key press. Do I have that right?**

Yes. The `hold_key` action in the browser toolset of the Claude beta Messages API uses the same key names as the `key` action and the same "+" chord syntax. A chord written like "ctrl+a" and common names like "Return", "Tab" or "Escape" therefore carry over. What differs is the behavior: `key` presses a key or chord, while `hold_key` holds a key or key chord down for a duration and then releases it. Its input type is `BetaBrowserHoldKeyInput`.